Under a restricted compliance configuration, such as zero data retention, the Claude Tag API (beta, Claude Enterprise organizations only) accepts less from Terraform. It refuses requests to set up a channel, attach a Bundle, or change a setting. Channel removal remains possible, and the API carries it out even while Claude is on in that channel. Leave `enabled` as it is before such a removal.